If a request asks to add three permissions to a role-based access control (RBAC) custom role that already holds one of them, the Claude Compliance API feed (`GET /v1/compliance/activities`) still gets three activities. Counting every requested permission this way keeps the audit record complete when a request is retried. It also means that an entry does not show that the permission was new to the role. Each entry carries `role_id`, `resource_id`, `resource_type` and the permitted `action`, under the type `rbac_role_permission_added`.